Fast mode in Claude Code, the high-speed configuration toggled with `/fast`, persists across sessions by default on the Anthropic API. If you turn it on in an interactive session, later sessions on a supported model keep it. Fable 5.2 has a stricter rule: it persists there only if you turned it on while using Fable 5.2. To stop the carryover, you can configure per-session opt-in, which resets fast mode each session.